A city library system is choosing how its reference desk assistant will recover when a patron's question is declined. The assistant reaches Claude through Microsoft Foundry, and a colleague forwards sample code in which the API switches models by itself.

That sample relies on server-side fallback, a beta feature in which a request's `fallbacks` field has the API retry a refusal on another model. It is available on the Claude API and on Claude Models on Google Cloud (Anthropic managed), but not on Microsoft Foundry. Sending the field there returns a 400 `invalid_request_error`:

```text
The `fallbacks` parameter is not supported for Azure AI Foundry requests.
```

The library's developers should leave `fallbacks` out of their requests. To recover from a refusal on Microsoft Foundry, they can use client-side fallback or write their own retry.